An infrastructure engineer named Tomasz gets a request from the finance team: they want an AI agent to reach the company's billing account. His first question is where the connecting piece runs. Is it a program on one of his machines, or something the agent reaches across the network?

The team uses Paddle, and the Paddle plugin listing on the Claude marketplace answers him directly. The connecting piece is the Paddle MCP server, the server through which an agent reads Paddle account data and takes actions. The listing describes it as "a remote, hosted MCP server," so it is reached over the network and is not a local program. The agent connects to it over HTTPS.

After that HTTPS connection is made, the listing says, the agent can carry out pricing, billing, reporting and integration work. Tomasz records the server as a remote, hosted dependency.